**Questions and answers: scope and project detection in the ServiceNow SDK plugin for Claude**

*Does the plugin deal only with applications?*
No. According to its Claude marketplace listing, the ServiceNow SDK plugin helps with three kinds of ServiceNow work: applications, workflows, and agents. The listing says developers can use it to build, extend, and manage them, and that this is done using the ServiceNow SDK.

*What marks a project as a fluent application?*
The plugin's skill, now-sdk, identifies a fluent application by one file and its location. The file is `now.config.json`, and the place is the project root.

*Why does that file matter?*
One of the skill's stated conditions for use is that the user prompts for edits within a fluent application. Since `now.config.json` at the project root is what identifies such an application, the file is how that condition is recognized.

*Is the file the only way the skill comes into use?*
It is not. The description of now-sdk also says to use the skill whenever the user mentions any of three terms: fluent, ServiceNow, or the now-sdk. That condition rests on what the user says and stands as an alternative to the one about edits.

*Who is the plugin meant for?*
The listing addresses developers, specifically those who build, extend, and manage ServiceNow applications, workflows, and agents.